A developer looking for the full specification of event subscriptions in the Model Context Protocol will find it in the GitHub repository `modelcontextprotocol/ext-events`. The group responsible for maintaining that work is the Tasks and Events Working Group, and the proposal behind it is SEP-3415, which is Final. The extension that all three belong to is MCP Events (`io.modelcontextprotocol/events`), and despite the Final proposal its release status is Beta.